Someone who wants to make an object can describe it to Claude and receive a 3D model designed from that description. The model is open to further work: the person can refine the design, test it, and go on to build it. Anthropic's name for this Claude feature, which was announced as a beta in December 2026, is Claude 3D Builds.